**Diagnosing a volume that will not mount for the helper pod**

`describe pvc` and `describe pod` are the two `kubectl` checks that separate one storage problem from another. Either a ReadWriteOnce volume is already attached to a different node, or the chosen storage class cannot provide the access mode that the claim asked for. Both can leave the helper pod used for copying files unscheduled, with an event about its volume. Binder Gauntlet's cluster guide, in Anthropic's anthropics/life-sciences repository, lists this as the symptom of the utility pod being `Pending` with a volume event.